**New to Claude Code here. Faster sounds better, so shouldn't I just leave fast mode on for everything, CI included?**

Not for everything, since fast mode charges more per token than standard speed. It is meant for interactive work, where response latency matters more to you than cost. Good fits are rapid iteration on code changes, live debugging sessions, and time-sensitive work against a tight deadline.

Standard mode is the better choice for long autonomous tasks where speed matters less, for batch processing or CI/CD pipelines, and for any cost-sensitive workload. Your CI jobs fall in that second group. Use `/fast` to switch it on when you need quick responses and off when cost is the priority.